**Q: Where did the timestamp `version` on skill versions go? Ruby SDK, beta Skills resource.**

It was removed in Anthropic Ruby SDK 1.67.0 (2026-08-27). A skill version in the beta Skills resource (`client.beta.skills`) no longer has the Unix-timestamp `version` attribute. You address it by its `id`, a value that starts with `skver_`.

The classes were renamed in that release too. A skill version is now `Anthropic::Beta::Skills::BetaSkillVersion`, and its deleted counterpart is `BetaDeletedSkillVersion`. These two replaced the `Version*Response` classes. Code that read `version` to identify a skill version should read the `skver_…` `id` from the `BetaSkillVersion` object, and type references to the old response classes need the new names.